A brewery lets its agent order hops and malt through a function in the brewery's own code. Some orders may go straight through, others need the head brewer's approval, and the first draft of the client simply executes every request.

Claude Managed Agents (beta) delivers each request as an `agent.custom_tool_use` event, and its `evaluated_permission` tells the client what to do. With `allow`, run the tool. With any value other than `allow` or `ask`, don't run it. With `ask`, send the decision before anything else. In Python, where `allowed` holds the brewer's answer:

```python
client.beta.sessions.events.send(
    session_id,
    events=[
        {
            "type": "user.tool_confirmation",
            "tool_use_id": event.id,
            "result": "allow" if allowed else "deny",
        },
    ],
)
```

Place the order and send `user.custom_tool_result` only if the brewer approved the call.